**Briefing: the Coupler.io plugin and its four tools**

*What it is.* Coupler.io appears in the Claude marketplace as a plugin that a user can add to Claude. The marketplace presents it under the tagline "Access business data from hundreds of sources."

*What it connects to.* The link runs between Claude and the user's Coupler.io data flows, the channel through which the plugin reaches business data. With that link, a user can analyze business data without leaving Claude. The categories covered are multi-channel marketing, financial, sales and e-commerce data, along with other business data. The "hundreds of sources" in the tagline return in the plugin's description, which says that users can query marketing, sales and finance metrics from that many sources.

*What tools it provides.* A tool is a named operation that the plugin supplies to Claude, and Coupler.io supplies four of them:

1. `get-data`
2. `get-schema`
3. `list-dataflows`
4. `get-dataflow`

*How the names are written.* All four tool names are lowercase and join two parts with a hyphen. Three begin with `get` and one begins with `list`. The term "data flows" is two words in the plugin's description but a single word in the tool names, and the number differs between the two tools that use it: `list-dataflows` is plural, while `get-dataflow` is singular.